Claude reaches many different applications through one consistent interface, and a developer can build a connector for any tool. Both points follow from the fact that Claude's connectors, which let Claude access outside tools, run on an open, universal standard. A common comparison is USB-C: one shared way of plugging in, applied to AI. The standard's name is the Model Context Protocol, abbreviated MCP.